**Q: Apart from length and layout, what does a Zoom plugin skill need to contain?**

Three content guidelines appear in the skill format rules of the Zoom plugin in anthropics/knowledge-work-plugins. Contributors are asked to include code examples, meaning real, working code that developers can use. They are asked to document gotchas, which the guide describes as common mistakes and limitations. They are also asked to link to official sources, with a preference for Zoom documentation. When both a Zoom documentation page and some other official page cover the same point, the Zoom documentation is the preferred link.